**How to adjust the way Claude Code responds without losing its coding defaults**

An output style is a file that injects instructions into Claude Code's system prompt. These steps follow Anthropic's advice from June 18, 2026.

1. **Check the built-in output styles first.** Proactive covers autonomy, Explanatory covers teaching mode and Learning covers collaborative coding. Anthropic says these three meet the most common needs, and using one means there is no style file for you to maintain.

2. **Consider appending instead.** If all you need is to add specific coding standards, output formatting or domain-specific knowledge, Anthropic says that appending to the system prompt with the `append-system-prompt` flag is the best fit. Keep the addition short and consistent. Anthropic warns that adherence has diminishing returns here: in general, Claude follows the instructions less strictly as more are supplied this way, and contradictions among them make this worse.

3. **Decide whether Claude Code should remain a software engineering assistant.** A custom output style replaces the default style. By default this drops the instructions telling Claude that it helps with software engineering tasks, along with guidance on scoping changes, adding or omitting code comments, handling security concerns and verification habits like running tests before calling work complete. The result is more of a general assistant.

4. **Keep the defaults if you still write code.** Put this setting in the frontmatter of your style file in `.claude/output-styles/`:

```
---
keep-coding-instructions: true
---
```

With that line set, your custom style does not replace the default one.